**Overriding or clearing a workspace rate limit in the Claude API**

Putting rate-limit overrides in place for a workspace and clearing them are both handled by a single call in the Claude API's beta organization endpoints. The scope of that call is one rate-limit group within one workspace. The request is a `POST` whose path carries both a workspace ID and a rate limit ID:

```
POST /v1/organizations/workspaces/{workspace_id}/rate_limits/{rate_limit_id}
```

This operation is called Set Workspace Rate Limits.